**How do I decide whether a Claude chat is okay to share by public link?**

I use Claude for all sorts of things and often want to show people a conversation. Is there a quick test for which chats are fine to put behind a public link?

Ask yourself whether you would post the chat's contents on the open web. If you wouldn't, don't create a public link for it. On Free, Pro, Max, and Ultra plans, a public link lets anyone who has it view a snapshot of the Claude chat, so treat it as public. It can't be limited to specific people, recipients can forward or post it, and viewers can copy or screenshot what they see.